A tailoring shop's order-status assistant is refused Claude API access, and the freelancer who maintains it plans to log in to the server, extract the identity token and pick it apart field by field. A web page usually spares her that work.

The assistant signs in through Workload Identity Federation on Claude Platform, which exchanges an identity provider's JWT for a short-lived Anthropic token. The Claude Console keeps an authentication history at https://platform.claude.com/keys/workload-identity?tab=history. For recent exchange attempts it shows:

- the issuer and the federation rule that Anthropic evaluated,
- the JWT claims that it inspected,
- the validation step that failed.

She should open this page first, since the `401` response itself reads only `Authentication failed`. What the history shows usually makes decoding the JWT and checking its claims by hand unnecessary.